Triage tickets are one of the areas that a user of ElevenAgents, the ElevenLabs voice and chat agents, can reach through Claude. For creating tickets, the listed tools are `agents_create_triage_ticket` and `agents_create_manual_triage_ticket`. For adding comments, they are `agents_add_triage_ticket_comment` and `agents_add_triage_ticket_turn_comment`. These four belong to the ElevenLabs plugin, as shown on its page in the Claude marketplace.